Before the customer's browser is redirected, an app that uses Linked billing has a back-end call to make. The back end hands the authorization parameters to `auth.claude.com` and receives a `request_uri` in return, and the browser redirect uses that value. The step isn't optional for Linked billing in Claude Platform OAuth, which is in beta. Its name is pushed authorization request (PAR), specified in RFC 9126.